**Independent versioning of MCP authorization extensions**

"Versioned independently" is the property that describes how MCP authorization extensions, which add authorization mechanisms to the core Model Context Protocol, are versioned. According to the 2026-07-28 authorization specification, the extensions follow the core MCP versioning cycle, but they may adopt independent versioning as needed. The label therefore does not mean that every extension has a separate cycle of its own.